The "Note for LLMs/Agents" in the Zoom plugin's SDK Upgrade Guide covers what to do when Zoom's changelog links fail. If the changelog URLs, such as https://developers.zoom.us/changelog/, return a 404 or have moved, the note tells a language model or agent to run a web search for "zoom developer changelog" or "zoom sdk changelog" to find the current location. The reason given is that Zoom occasionally restructures its documentation. The guide belongs to the partner-built Zoom plugin in Anthropic's knowledge-work-plugins repository.